**Five marketplace URLs: two accepted, three rejected**

`https://github.com/acme/plugins` and `https://github.com/acme/plugins.git` both pass. `https://github.com/acme/plugins/tree/main` fails for its longer path, `https://github.com:8443/acme/plugins` for a port that is neither 443 nor 80, and a URL on any host besides github.com for its host. Each failure is a `400`, as are embedded credentials, more than 2,048 characters, an absent URL, an unexpected field, or a body that is not a JSON object. These checks apply to `repository_url` on `POST /v1/organizations/plugin_marketplaces/validate_repository` in the Plugins API for Claude Enterprise.